**Error handling in a Code Mode redaction hook**

A `PostToolUse` hook that redacts output from `REPL`, the tool that runs Claude's JavaScript in Claude Code's experimental Code Mode, needs its own error handling. If the hook crashes, times out, or prints invalid JSON, Claude gets the original output. Catch the error and print a copy of `tool_response` with placeholder text in the fields you redact:

```json
{
  "hookSpecificOutput": {
    "hookEventName": "PostToolUse",
    "updatedToolOutput": {
      "code": "(await $`cat notes.txt`.text())",
      "result": "REDACTED",
      "stdout": "REDACTED",
      "stderr": "REDACTED",
      "toolsUsed": ["Bash"]
    }
  }
}
```